**What does the O'Reilly plugin in the Claude marketplace actually connect to?**

It connects Claude to O'Reilly's catalog of resources for developing technical and professional skills. The marketplace listing describes that catalog as extensive and high-quality, and it sums up the plugin's purpose in one line: "Discover O'Reilly's expert learning content." The aim is to help a user find O'Reilly learning material from within Claude, whether the skill they want to build is technical or professional. The listing page has an "Add to Claude" link, which opens in a new tab.